**Q: In a Claude Code session. Marketplace at your-org/plugins isn't added yet. One-liner to get deploy-helper?**

Run `/plugin install` with the plugin's bare name, and pass the marketplace's source through `--marketplace`:

```text
/plugin install deploy-helper --marketplace your-org/plugins
```

That single slash command adds the marketplace (the plugin catalog in that GitHub repository) and installs `deploy-helper` from it. Two conditions apply. Your Claude Code version must be v2.1.275 or later, and the source can't contain spaces when you give it inside a session, which matters mostly for local paths. Whether Claude Code asks you to confirm depends on your version and on the kind of source.